A release coordinator notices that the chat channel announcing deploys has been oddly quiet and realizes nothing would have told anyone if it had broken. The fictional worked incident in the deploy-rollout triage reference of Anthropic's On-Call Kit describes exactly this gap. Its deploy feed went silent while deploys kept landing, and a human noticed six days in, asking "why is this feed so quiet?", because no alert existed for feed silence. After the fix was verified, the incident ends by adding a starter alert on feed silence, firing when the feed is quiet for more than 24 hours while deploys are still landing. The stated aim is that the next regression "is caught by a rule, not a bored human." The coordinator can copy that condition: silence over 24 hours combined with deploys landing.